**Parsing Zoom MCP results safely**

Field names copied from older examples are not what a parser for Zoom MCP output should be built on. Code that reads results from Zoom's hosted Model Context Protocol server, including output of the `search_meetings` tool for semantic meeting retrieval, should check the shape of the live response coming from the server. This guidance belongs to the zoom-mcp skill of the Zoom plugin for Claude.